After her company moved its agent workloads to Claude Platform on AWS, Noor finds that her history-fetching script still points at `api.anthropic.com`. She needs the right address for the new setup and cannot see where the region goes.

On Claude Platform on AWS, the List Events endpoint of the Claude Managed Agents beta API has its own hostname, and the AWS region is part of it:

```
https://aws-external-anthropic.$AWS_REGION.api.aws/v1/sessions/$SESSION_ID/events
```

The path, `/v1/sessions/$SESSION_ID/events`, matches the one on the Claude API, and a GET request to it returns the session's events, its recorded messages, tool calls and status changes. Noor fills `AWS_REGION` with her region and `SESSION_ID` with the session's identifier. She also changes authentication: the AWS request is signed with SigV4 using AWS credentials and sends an `anthropic-workspace-id` header.